**Change request: enable outbound email for self-hosted Claude Managed Agents on Kubernetes**

**Purpose.** Configure email once on the server so that risk detection, which sends alerts by email, can be turned on for agents afterward. Access to the self-hosted product comes through the Anthropic account team.

**Step 1: settings.** Add the SMTP server under `config` in the `server` block that the Helm values already have. A second `server` block would produce no error, and Helm would keep only the last one. If a `console` section exists, add `url` to it, because two `console` sections prevent startup.

**Step 2: password.** Run the first command alone, type the password and press Enter, which keeps it out of shell history.

```bash
IFS= read -rs SMTP_PASSWORD
```

```bash
[ -n "$SMTP_PASSWORD" ] && printf '{"data":{"CMA_MAIL__PASSWORD":"%s"}}' "$(printf %s "$SMTP_PASSWORD" | base64 | tr -d '\n')" \
 | kubectl -n cma-server patch secret cma-server-keys --type merge --patch-file /dev/stdin
unset SMTP_PASSWORD
```

Expected output is `patched`. Other keys in the Secret survive the merge. Substitute the value of `server.secretName` for `cma-server-keys` when it's set.

**Step 3: restart.** Apply the settings change so that the server restarts.

**Risk.** A check that is running at the moment of the restart fails.

**Verification.** Look for `risk detection digest email: on` in the startup log, which shows that the servers use the settings. Then send a test for each recipient, with the real address in place of `user@example.com`:

```bash
kubectl -n cma-server exec deployment/cma-server -- /usr/local/bin/cma-server check-mail \
  -config /etc/cma-server/config.yaml -to user@example.com
```

**Condition on names.** A values file with `earlierNames: true` uses earlier object and command names, so look those up before running the commands above.